Claude Fable 5.1 and Claude Opus 5.5 illustrate a round trip under preserved thinking, the Claude API feature that determines which earlier thinking blocks a model can use. After a switch from Claude Fable 5.1, Claude Opus 5.5 can't read the existing blocks and answers without that reasoning. On the return, Claude Fable 5.1 reads its own blocks again and also the block Claude Opus 5.5 added. This works because the API never changes your messages, and a dropped block doesn't count as a change to the conversation.